The Claude apps and the Claude Platform (API), counting Claude Platform on AWS and Claude in Microsoft Foundry, are where Claude's file generation features are offered. That availability decides where generated files get signed provenance metadata, since the metadata is attached as Claude creates the file. On a platform without these file generation features, it does not apply. The metadata in question is the Content Credential, which follows the C2PA open standard.